**Q: We deploy PHP services on both AWS and Vertex. Which SDK releases brought the Claude Platform on AWS client and the Vertex EU region?**

The Anthropic PHP SDK added its AWS client for Claude Platform on AWS in version 0.21.0, on 2026-05-11. The Vertex EU region came earlier, in version 0.14.0 on 2026-04-10.

A release between those two is relevant if you also use Amazon Bedrock. Version 0.15.0 (2026-04-14) switched the Bedrock Mantle client to using an auth header, and it also enabled the client's upload methods. The Bedrock Mantle client had been created in version 0.11.0 (2026-04-07). All of these changes predate or are part of 0.21.0.